A customer-support bot pulls ticket history from an external tool server. After the developer moved it to a locked-down network setup, starting a run began failing immediately with a 400 error that names some blocked hosts.

This is how Claude Managed Agents responds when an agent declares MCP servers that its environment does not permit. An environment is the template for the session's container, and under `limited` networking it denies traffic by default. Creating a session for an agent whose MCP servers are not permitted fails with a 400 naming the blocked hosts.

Either of two changes fixes it. The developer can add each MCP server domain to `allowed_hosts`, using the hosts named in the error as a guide. Alternatively, one field permits the agent's configured MCP server endpoints without listing them:

```json
{
  "networking": {
    "type": "limited",
    "allow_mcp_servers": true
  }
}
```

That field defaults to `false`.